**`Not in the commit:` from Claude Code's /ship**

`Not in the commit:` is a line that `/ship`, the Claude Code command that opens a pull request, can show before a file name such as `CLAUDE.md` or a GitHub Actions workflow. That file was left out of the commit. To add it, wait until the pull request is open, commit the file on the pull request's branch, and push from your shell:

```bash
git push origin <branch>
```